# Briefing: How Startups Keep Pace With Changing Models

**Basis:** interviews and remarks in "The Claude Code guide for startups" by Michael Segner, August 20, 2026. Company results are the speakers' own claims.

**The condition.** Model capability keeps shifting. The guide's Rule 4, "Build for rebuilding," says the featured startups responded by treating very little as permanent, dropping even groundbreaking features and critical scaffolding once they became sunk costs. Many saw the habit as part of their competitive advantage.

**Adopting new models.** Higgsfield co-founder and CEO Alex Mashrabov said new video and image models arrive constantly, and each one needs new skills, evaluations, routing logic and production testing before deployment. He said Claude Code cut that cycle from days to hours, so Higgsfield can identify a production issue and deploy the fix in the same session. Against companies with 10x the headcount, he said, such leverage "changes everything."

**Re-architecting.** Harvey's Head of Applied AI, Niko Grupen, spoke at a May 2026 Code with Claude event about emergent reasoning, agentic automation, and planning and orchestration, each a wave that required a full re-architecture of Harvey's platform. Without the willingness to scrap it and "go agent native," he said, Harvey could not have these capabilities.

**Isolating causes.** Mukund of Emergent said his company's app builder also runs on Anthropic models, which lets the team debug a product behavior locally via Claude Code and separate model behavior from a harness issue. He credited this with greatly improving triage cycles.

**Tracking the frontier.** Rule 5, "Prototype, dogfood, productionize," argues that developers who advance their agentic coding practices understand model capabilities better and see how harness design evolves at the frontier. They can apply both to their own agents and products.